**Q: Does "Continue without a limit" mean unlimited spend for my app? The label sure reads that way.**

The label suggests it, but no. On the Linked billing approval page, **Continue without a limit** means only that no new spend cap is saved. A spend cap is the US dollar amount that limits what your app can bill that customer each month.

What applies afterward depends on history. If the customer saved a cap for your app earlier, that cap still holds. If they never did, their default cap takes effect. There is one more exception: until your app is live, separate cap rules for testing apply, so results from pre-launch trials may differ. Linked billing is in beta as part of Claude Platform OAuth, and behavior can change.